Printing streamed text as it arrives while also keeping each block's full text requires two actions per piece: print it and append it. The Claude Cookbook does both when streaming extended thinking from Claude Sonnet 5.5 through `client.messages.stream` in the Anthropic Python SDK. So that reasoning and answer do not mix, the stored string is emptied each time a block starts. That string is named `current_content`, and its length can be reported when a block stops.

```python
current_content = ""
for event in stream:
    if event.type == "content_block_start":
        current_content = ""
    elif event.type == "content_block_delta":
        if event.delta.type == "text_delta":
            print(event.delta.text, end="", flush=True)
            current_content += event.delta.text
        elif event.delta.type == "thinking_delta":
            print(event.delta.thinking, end="", flush=True)
            current_content += event.delta.thinking
    elif event.type == "content_block_stop":
        print(f"\n[{len(current_content)} characters]")
```